**Am I right that only some reference tables in the anthropics/healthcare fraud-detection skill need special parsing? I'm curious about `pfs` versus `leie`.**

That's correct, and those two show the contrast. The source for the `pfs` table has a 10-row title and copyright preamble followed by 32 positional columns. The fraud-detection skill ingests it with these options:

```
opts:{skip:10, all_varchar:true}
```

A `select` then projects the roughly 10 columns that detectors use.

By comparison, `leie` has a clean header in row 1, as do the `article_x_*`, `lcd*` and `ncd_*` tables. All of those load with a plain call:

```
read_csv(header=true)
```